**To verify a Zoom webhook signature, I just HMAC the request body with the secret and compare, correct?**

Not quite, because the signed message holds more than the body. The example in the partner-built Zoom plugin, from Anthropic's knowledge-work-plugins repository, joins `v0`, the `x-zm-request-timestamp` header and `JSON.stringify(req.body)` with colons. It hashes that message with HMAC-SHA256 keyed by the webhook secret, takes the hex digest, prefixes it with `v0=` and compares the result to the `x-zm-signature` header.

```javascript
function verifyWebhookSignature(req, secret) {
  const message = `v0:${req.headers['x-zm-request-timestamp']}:${JSON.stringify(req.body)}`;
  const hashForVerify = crypto
    .createHmac('sha256', secret)
    .update(message)
    .digest('hex');

  const signature = `v0=${hashForVerify}`;
  return signature === req.headers['x-zm-signature'];
}
```